While a hotel concierge agent's long search runs, the backend sends Claude follow-up messages, and some of them point to extra tools that turned up. Those Messages API requests fail with the 400 error ``a `tool_result` that holds a `tool_reference` block``.

The search is an async call, and its follow-ups are late results, which can't contain `tool_reference` blocks. The repair depends on the kind of follow-up.

For a progress update, the developer removes the blocks, and removes the result too if nothing else is in it. If that leaves the `user` message empty, the request isn't sent; the call's next result goes out when it's ready.

For a late result that ends the call, the blocks are also removed. If no `content` remains, the developer adds short text saying how the call ended, such as "Search finished." Claude doesn't receive whatever is removed.